**Telling the Claude API which workspace a request runs in**

*An admin handed me a Developer API key and said it's scoped to the whole organization. I'm using Anthropic's client SDK. How does a request end up in our team's workspace?*

You name the workspace yourself. With a Developer API key scoped to the organization, the Claude API requires the `anthropic-workspace-id` header, and its value is the ID of the workspace in which the request runs:

```http
anthropic-workspace-id: wrkspc_01AbCdEfGhJkLmNpQrStUvWx
```

Replace the sample ID with your team's workspace ID. Using the client SDK doesn't remove this step. The SDK sends the authentication, `anthropic-version` and `content-type` headers automatically, but `anthropic-workspace-id` isn't among them, so your code has to pass it.